Finding the direct link to a particular digital flipbook in a Flipsnack account can be done from Claude. A user lists or searches the collections using a keyword, a folder or a status, then opens the complete details of the collection in question, where the direct link appears. Both steps are capabilities of the Flipsnack connector, which needs admin access to a Flipsnack workspace on a paid plan.